**Q: New to this. Who is the "end customer" when people discuss user profiles on the Claude API? Is that me, since I'm the one calling Anthropic?**

It isn't you. You are the organization calling the Claude API, and end customers are your own customers, the ones who use Claude through your product or platform. Someone typing into the support chatbot inside your app is an end customer. So is a developer who buys API access from you, such as through a gateway you operate. They count even if the name Claude never appears in front of them. User profiles exist for this group: you create one per end customer so Anthropic can tell their traffic apart.